Get Review Case belongs to the beta Compliance API on the Claude Platform, and its job is to read one review case. The case is identified by the `case_id` segment of the path, and the method is GET:

```
GET /v1/compliance/review/cases/{case_id}
```

It differs from List Review Cases, `GET /v1/compliance/review/cases`, which returns the cases of every organization that the API key can reach.